A multi-select enum in a Model Context Protocol (MCP) form mode elicitation schema has `"type": "array"` under the 2026-07-28 specification. It can set `minItems` and `maxItems`, and its `default` is an array. Without titles, `items` is `{"type": "string", "enum": [...]}`. With titles, `items` holds an `anyOf` list of `const` and `title` pairs, in contrast to titled single-select enums, which use `oneOf`.

```json
{
  "type": "array",
  "minItems": 1,
  "maxItems": 2,
  "items": {
    "anyOf": [
      { "const": "#FF0000", "title": "Red" },
      { "const": "#00FF00", "title": "Green" },
      { "const": "#0000FF", "title": "Blue" }
    ]
  },
  "default": ["#FF0000", "#00FF00"]
}
```